The Bedrock edition of Anthropic's Prompt Engineering Interactive Tutorial handles security reports separately from ordinary bugs. Its contributing guidelines ask anyone who discovers a potential security issue in the project to notify AWS/Amazon Security through the vulnerability reporting page at http://aws.amazon.com/security/vulnerability-reporting/. They add an explicit warning: "Please do **not** create a public github issue."